**Q: I use Claude in chat daily, but it only helps while I'm sitting there typing. Is there a part of AI Fluency for Scientists about getting past that?**

Yes, the part called "Learn to work agentically." Claude Academy's AI Fluency for Scientists (beta) makes the same observation you did: in a chat you direct every step, so the AI saves you time only while you are present. Working agentically means handing over a whole workflow, and the course teaches both how to do that and how to know whether you can trust the result. You end with a tested skill that does part of your work the way you would, and an agent that reports on your field every week.